To fully realize the potential of agentic systems, a hard step cannot be skipped, according to Yusuke Kaji, who is General Manager of AI for Business at Rakuten. In a Q&A with Anthropic about Claude Managed Agents, he admitted that the step is tough and still described it as required. The step he meant is the company-wide AI strategy that Rakuten calls "AI-nization."